Risk detection is a feature of self-hosted Claude Managed Agents that monitors agent behavior. Once it is turned on, Claude reviews your agents' sessions in a check that runs every day. The feature alerts you to behavior rated high risk, and it can pause risky agents automatically, which means an agent that misbehaves can be stopped without someone intervening by hand.